# Reading the response to a zero-token request

An empty reply is the normal outcome of cache pre-warming on the Claude Messages API. Pre-warming places a system prompt or tool definitions in the prompt cache ahead of real user traffic, which can reduce time-to-first-token on a user's first interaction. This Python SDK call does it, with the text shortened for display:

```python
client = anthropic.Anthropic()

prewarm = client.messages.create(
    model="claude-opus-5-6",
    max_tokens=0,
    system=[
        {
            "type": "text",
            "text": "You are a travel planner. Destination guide: ...",
            "cache_control": {"type": "ephemeral"},
        }
    ],
    messages=[{"role": "user", "content": "warmup"}],
)
print(prewarm.stop_reason)  # "max_tokens"
print(prewarm.content)  # []
print(prewarm.usage)
```

Each part of the result has a specific meaning.

- **`content` is `[]`.** With `max_tokens=0`, the API reads the prompt, writes the cache at the `cache_control` breakpoint and returns immediately. The `"warmup"` message is read into the model but never answered, and any string with non-whitespace content could replace it.
- **`stop_reason` is `"max_tokens"`.** This is the expected value for a pre-warm request.
- **`usage` is fully populated.** The field to check is `cache_creation_input_tokens`, which confirms that a write took place. A value such as 5120 means that many tokens went into the cache.
- **`output_tokens` is 0.** No output tokens are billed.

The call still has a cost. If the prefix was not already cached, the request incurs a cache write charge like any other request. If no write appears, check that the prefix reaches the minimum cacheable token count for the model and platform.